**Get Invite and Delete Invite (Claude API, beta)**

Get Invite and Delete Invite both act on a single organization invite, which is identified by `invite_id` in the path. The Claude API beta reference lists them as:

```
GET    /v1/organizations/invites/{invite_id}
DELETE /v1/organizations/invites/{invite_id}
```

Get Invite retrieves an invite by its ID. Delete Invite deletes a pending invite.